A people-operations director assumes that, because her company has no union anywhere, collective rules will not touch its growing office abroad. Her employment counsel is less sure.

Item 6 of the briefing request in the international-expansion skill of Anthropic's employment-legal plugin, titled Employee representation, tests that assumption with outside counsel. It asks whether there are works council, employee representation, union or collective bargaining requirements in the country. It asks at what headcount they trigger, and what consultation or co-determination rights apply. Its last question targets the director's belief: "Are we covered by any sectoral collective agreement even if we are not unionized?"

The skill leaves the answers to local counsel because these obligations vary by country, role, headcount and industry. The request states the 12-month target headcount up front, which gives counsel a number to compare with any trigger.